A `delivery` with `type: "poll_event"` in Anthropic's Compliance API remote session messages marks an event delivered with or without a Poll tool call: another person's Slack message, another bot's post, a wake-up, or an event from a subscribed source. Its `authority` field says how the session treats the event, not who sent it, so a Claude session's Slack post is `world_event`. Values are `human_principal` (a person trusted to direct the session on its user's behalf), `human_other` (a person not treated as directing it for this event), `peer_agent` (another agent) and `world_event` (observed rather than sent). Null means no class or an unlisted one.